Two details separate the recommended replies for a memory path that cannot be found: an opening "Error:" and a closing "Please provide a valid path." All the replies share the core `The path {path} does not exist`. The reply with both additions belongs to `str_replace`. The one with the closing request but no prefix belongs to `view`. The prefix alone is used by `insert` and `delete`, and by `rename`, which substitutes `{old_path}` for `{path}`. These five commands are part of the Claude API memory tool, where your application executes each request and may word its results differently if required.